**One task, two surfaces, a single request**

Some jobs begin on the web and end in a desktop application, such as reading the heading on example.com and placing it in a text editor that is already open. Claude can take on both halves in one request when `tools` lists an instance of each beta toolset from the Python or TypeScript SDK. No dispatch code is needed with the tool runner, which delivers each call to the matching instance according to the call's `toolset_name`, either `browser` or `computer`.

```typescript
tools: [browser, desktop]
```